**How do I control whether a custom tool call needs sign-off first? Managed Agents, Amazon Bedrock.**

Set the custom tool's `permission_policy`. In Claude Managed Agents on Amazon Bedrock (beta), a custom tool is one your API client runs, and this policy tells the server how to decide each call to it. Three policies exist:

- `always_allow`: the server allows the call.
- `always_ask`: the server asks for a `user.tool_confirmation` before the call goes ahead.
- `auto`: the server judges each call separately and can allow it, ask for confirmation, or refuse it.

Choose `always_ask` when every call must be confirmed. With `auto`, expect all three outcomes, including a refusal.